**I run a small shop and I'm not technical at all. If I add MyChatBot to Claude, I can manage the sales bot just by chatting, right? Or will I still end up clicking through an admin panel?**

You have it right. The MyChatBot connector for Claude lets you build your MyChatBot AI sales agent and then run it from a Claude chat, in plain English, without opening a dashboard. The agent is the assistant that talks to your customers on your website, Telegram, WhatsApp and Instagram. MyChatBot's listing describes setting it up, teaching it your business, checking on orders and sending outreach as things you do through Claude. You do need a MyChatBot account.